A retired railway clerk sees through Claude that an instalment on his Bajaj Finance loan is coming up. His first thought is to ask Claude to pay it, and while he is there, to apply for another product in his name.

The Bajaj Finance connector for Claude cannot do either, because it is read-only. It retrieves his information but never makes payments, never changes his account and never submits applications on his behalf. Through it he can view his active loans, their status, EMI amounts (the instalments due) and outstanding dues, look at his EMI Network Card, and get answers about products, charges and eligibility. Paying the instalment, editing the account or applying for a product has to happen outside the connector.